**Why scvi-tools 1.0 or later is needed for the current setup call**

Upgrading scvi-tools to version 1.0 or later is the remedy when the data-setup method on a model class cannot be found. Releases older than 1.0 are the ones affected. Anthropic's bio-research plugin, in the knowledge-work-plugins repository, records this in the known compatibility issues table of `environment_setup.md` for its scvi-tools skill, under the entry "`setup_anndata` not found". The command it gives for moving to the latest release is:

```bash
pip install --upgrade scvi-tools
```